**Q: I've been building on Claude Managed Agents for a while, and I assumed domain filtering only exists on the search tool, not on fetch. Right?**

That's mistaken: domain filtering covers both tools. In Claude Managed Agents, you can set `allowed_domains` or `blocked_domains` on an agent's `web_search` tool and on its `web_fetch` tool, and those settings decide what the agent reads on the web. The two tools don't need the same parameter. The example in Anthropic's August 19, 2026 Claude changelog entry puts `allowed_domains` on `web_search` and `blocked_domains` on `web_fetch`, so one tool is given domains that are allowed while the other is given domains that are blocked.